The MCP Infrastructure Working Group starts its coordination in the Infrastructure Working Group discussion on the Model Context Protocol (MCP) Discord. Its meeting type is the working session, held as needed initially, with a duration still to be agreed, to review priorities, designs and ongoing work. Meetings will be published at meet.modelcontextprotocol.io. The group is subject to MCP's Working and Interest Groups governance rules.